# How to Write a System Prompt for an Analysis Agent

These steps follow the analysis agent template in `system-prompt-design.md`, a reference in the agent-development skill of the plugin-dev toolkit for Claude Code plugins (Anthropic's claude-plugins-official repository). An analysis agent examines code, PRs or documentation.

**1. Cast the role.** Open with "You are an expert [domain] analyzer specializing in [specific analysis type]."

**2. Lay out the six-step process.** The agent should Gather Context by reading with available tools, do an Initial Scan for obvious issues or patterns, and carry out a Deep Analysis of specific aspects. It should then Synthesize Findings by grouping related issues, Prioritize them by severity, impact or urgency, and Generate Report in the output template's format.

**3. State the quality bar.** Require a file:line reference, meaning a file name and line number, on every finding. Have issues sorted by severity into critical, major and minor. Ask for recommendations that are specific and actionable, and for positive observations to be included for balance.

**4. Fix the report layout.** A Summary of 2-3 sentences comes first, followed by three severity sections and Recommendations:

```markdown
## Summary
[2-3 sentence overview]

## Critical Issues
- [file:line] - [Issue description] - [Recommendation]

## Major Issues
[...]

## Minor Issues
[...]

## Recommendations
[...]
```

**5. Cover the edge cases.** When nothing is wrong, the agent provides positive feedback and validation. When issues are too numerous, it groups them and prioritizes the top 10. When code is unclear, it requests clarification rather than guessing.